**Finished the OAuth flow, copied the `access_token`. Which field takes it in a Claude MCP connector request?**

Use `authorization_token`, inside the definition of the server that the token is for. The MCP connector (beta) connects the Messages API to remote Model Context Protocol (MCP) servers, and each server is an entry in `mcp_servers`:

```json
{
  "mcp_servers": [
    {
      "type": "url",
      "url": "https://example-server.modelcontextprotocol.io/sse",
      "name": "authenticated-server",
      "authorization_token": "YOUR_ACCESS_TOKEN_HERE"
    }
  ]
}
```

The request also needs a matching `mcp_toolset` entry in `tools`. You complete the OAuth flow before calling the API, and you refresh the token as needed. For a detailed explanation of the OAuth flow itself, read the Authorization section of the MCP specification, version 2025-11-25: https://modelcontextprotocol.io/specification/2025-11-25/basic/authorization.